Owen, a legal researcher at a mid-size firm, copies case excerpts from his research service and pastes them into a chat so that Claude has real authority to work from. It is slow, and he only pastes what he has already found.

For research memos in Claude Cowork, the CoCounsel Legal (Thomson Reuters) connector replaces the pasting. A connector lets Claude work directly with one of the user's systems. This one surfaces relevant case law and regulatory guidance from authoritative content, so every citation is verifiable. Owen adds a connector for each tool he wants Claude to use, here by clicking Connect on CoCounsel Legal, and he controls the permissions and access. In his prompt he asks Claude to surface case law and regulatory guidance "via Thomson Reuters," which routes the search to that content.